Marta manages a small range of European funds, and her board has asked how those funds might be labelled if the European Commission's proposed new rules go ahead. She already works in Claude and would like a first view there.

The Clarity AI plugin, listed in the Claude marketplace, addresses this question. Its listing summarises its purpose in one line: "Simulate fund classifications under proposed SFDR 2.0". SFDR 2.0 is a framework proposed by the European Commission, and the plugin lets a user assess how investment funds may be classified under it, directly from Claude.

To get it, Marta opens the Clarity AI page in the Claude marketplace and selects "Add to Claude". The word "may" matters for her board paper, because the framework is still a proposal and the classifications that the plugin gives are simulated.